A customer success agent receives a demand for account data from an address she can't match to any customer, and she wonders whether to leave it until the sender follows up.

For a Data Subject Access Request (DSAR) whose sender can't be verified, the dsar-response skill in Anthropic's privacy-legal plugin (claude-for-legal repository) has Claude draft this reply:

```markdown
We were unable to verify that this request came from the individual whose data
is at issue. To proceed, please [verification step]. We cannot provide personal
data in response to a request we cannot verify.
```

The skill says this "pauses the clock (arguably)" but warns against sitting on it: the verification request should go out within a few days, not on day 29. Its clock-start rule adds that the response clock starts on receipt, not on completed verification, unless the applicable regime says otherwise.